**Catching a missing or malformed Admin API key before any request (Python)**

A `ValueError` reading "Invalid Admin API key format." means the supplied key lacks the `sk-ant-admin` prefix. A `ValueError` beginning "Admin API key required." means that no argument was given and the `ANTHROPIC_ADMIN_API_KEY` environment variable held no key. Both checks run at construction time in `AnthropicAdminAPI`, the Python wrapper class that the Claude Cookbook defines for the Usage & Cost Admin API. Creating the client without arguments uses the environment fallback:

```python
client = AnthropicAdminAPI()
# inside __init__:
# self.api_key = api_key or os.getenv("ANTHROPIC_ADMIN_API_KEY")
```